**Q: My payroll numbers and my ledger don't agree this month. What exactly is month-end-prep comparing, and what usually goes wrong?**

The payroll cross-check in the month-end-prep skill, from Anthropic's Small Business plugin, adds three figures from your payroll connector: net pay, employer taxes and contractor wages. That sum should appear as the month's payroll expense lines in the ledger.

Any difference above 0.50, in the business's currency, becomes a reconciliation item. The skill names two usual causes. A payroll run may have been posted to the wrong month, or a payroll journal may not have been posted yet. The check runs only when Gusto or QuickBooks Payroll is connected.